Checking cost alone is not enough before moving routine, long-cost-tail work to a delegated Claude setup; accuracy has to be tested too. The reason lies in how Anthropic's result was obtained. It covers only the problems answered correctly by the delegated configuration on all runs, drawn from an easy slice of BrowseComp on earlier models. The setup in question is the orchestrator strategy, in which a frontier model runs the loop and lower-cost workers take the bulk tasks.